A venture investor knows what kind of asset she is looking for but has no names to search. She can describe a development stage and a mechanism, or a type of company, and she wants a list of whatever fits.

Discovery by criteria is the capability of the Maven Bio connector that serves this case, according to its listing in the Claude marketplace. The user states the attributes wanted in place of a specific name. The listing gives two example queries: "Phase 3 KRAS G12C inhibitors" and "public oncology companies with late-stage pipelines." The first describes drugs by trial phase and mechanism, and the second describes companies by public status, therapeutic area and pipeline stage. The investor asks Claude in the same plain language, stating her criteria as a short phrase.